A product manager, Yuki, is building a dashboard of Model Context Protocol (MCP) proposals that could affect her roadmap. Her columns so far read "open", "approved" and "closed", and several proposals fit none of them cleanly.

SEP-1850, accepted on 2025-11-28, defines the statuses for SEPs, the proposals kept as markdown files in the MCP specification repository. The main progression has four stages:

```
Draft → In-Review → Accepted → Final
```

Four additional terminal states exist: `Rejected`, `Withdrawn`, `Superseded` and `Dormant`. Yuki's single "approved" column hides the difference between `Accepted` and `Final`, which are separate steps, and her "closed" column merges four distinct endings. She can replace her three columns with these eight values and read each one from the `Status` field in the SEP's file.